A freelance writer is preparing a profile of a singer and needs to look closely at that singer's songs and albums. She wants to know which parts of a music integration for Claude deal with in-depth lookups. In the Melon plugin, listed in the Claude marketplace, six tools (named functions that the plugin provides) begin with the prefix `detail_`:

```
detail_get_playlist_songs
detail_get_content
detail_get_artist_songs
detail_get_artist_albums
detail_get_musicstory
detail_get_content_detail_url
```

The Melon listing describes one of the plugin's features as browsing detailed information about artists, albums and tracks, which matches what she is after. Two of the six names refer to an artist: `detail_get_artist_songs` and `detail_get_artist_albums`. She can add the plugin with "Add to Claude," keeping in mind that the service is currently available in Korean only.